**Classes of breaking change in the Anthropic Terraform provider's REVIEW.md**

REVIEW.md in anthropics/terraform-provider-anthropic sorts breaking changes into five classes:

1. The configuration is no longer valid.
2. The same configuration plans differently.
3. Existing state no longer reads, or reads as something else.
4. The same plan applies differently.
5. Requirements rise.

The file presents these as examples and says the list is not closed. Its test for anything unlisted is short: "if an existing user is worse off, it counts."